The support team at a travel startup just got its own area in the company's Anthropic organization, and Rahul's ticket-sorting job already has an account elsewhere in that organization. He would like his Go provisioning tool to put the existing account into the new area.

That is the job of `client.Beta.Organization.ServiceAccounts.Workspaces.Add`, a beta method in the Anthropic Go SDK that adds a service account to a workspace. It sends POST /v1/organizations/service_accounts/{service_account_id}/workspaces. The string after the context is the service account ID, followed by a params struct:

```go
var params anthropic.BetaOrganizationServiceAccountWorkspaceAddParams // fill in
member, err := client.Beta.Organization.ServiceAccounts.Workspaces.Add(ctx, serviceAccountID, params)
```

The call returns `*anthropic.BetaServiceAccountWorkspaceMember`, the same record type that `Workspaces.List` pages through, together with an `error`. Here `client` is the SDK client and `ctx` is a `context.Context`.